One retry after a 60-second wait is all that the canva-creator skill in Anthropic's small-business plugin allows when Canva reports too many requests. If the error recurs in that session, Claude halts and lets the business owner choose: drop to 1 candidate design per remaining row, pause and resume in 60 minutes, or stop and move to captions with what has already been generated. The skill's Canva Connect API reference attaches this back-off rule to the error code `RATE_LIMIT_EXCEEDED`.